**Getting a pull request through Claude Approvals**

Claude Approvals is worked through in four steps on a GitHub pull request. First, read the title of the **Claude Approvals** check, the status text beside its name. Second, do what that status calls for, such as asking someone with write access to approve, fixing the findings that Code Review posted, or waiting for a review to finish. Third, read the status again, since it can change at the next evaluation. Fourth, once the check passes, merge as the repository's GitHub rules allow. Claude can also post an approving review where the policy allows it.